# Acceptance test plan for a locked-down Managed Agents sandbox

This plan verifies a Claude Managed Agents (beta) cloud environment whose outbound access should stop at one host. An environment is the sandbox configuration that sessions use. The one under test is created with the Python SDK:

```python
environment = client.beta.environments.create(
    name="single-host-test",
    config={
        "type": "cloud",
        "networking": {"type": "limited", "allowed_hosts": ["api.example.com"]},
    },
)
```

| Case | Action | Expected result |
| --- | --- | --- |
| A | The sandbox requests an unlisted host on port 443 | A 403 response that names the blocked host (port 80 behaves alike) |
| B | The agent calls `web_fetch` on a URL at an unlisted host | The agent receives an error result |
| C | The agent calls `web_search` | Results from unlisted hosts are absent |
| D | The agent reads a file, memory store or GitHub repository attached to the session | Available |
| E | Repeat D with only `{"type": "limited"}` | Still available, though no host is allowed |
| F | Repeat B and C with no hosts listed and both `allow_package_managers` and `allow_mcp_servers` set to `True` | No page and no search result comes back |

Cases B, C and F matter because the two web tools execute on Anthropic's servers, not in the sandbox, and `allowed_hosts` still applies to them. The list is shared, so a host added for a web tool is open to the sandbox as well.

**Static check before running.** Confirm that the create request contains `networking`. If it is missing, the API applies `unrestricted`, which blocks only a general safety blocklist, and the cases above do not apply. Testers used to the Claude Console should note that its form begins at **Limited** with nothing else allowed.